**Q: I remember the BoldTrail plugin for Claude having tools named `getContacts` and `bridgeCallToContact`. Did I get those right, and which other contact and communication tools are listed?**

Both names are right. The BoldTrail plugin's Claude marketplace listing includes these contact and communication tools:

- `getContacts`
- `getFullContactDetailsById`
- `getContactActivityStream`
- `createContact`
- `addNoteToContact`
- `sendEmailToContact`
- `bridgeCallToContact`
- `listCampaigns`
- `assignCampaignToContact`

The listing describes matching capabilities in ordinary terms: finding contacts, opening a full profile and timeline, adding contacts and notes, sending an email, starting a phone call, and finding Smart Campaigns and assigning one to a contact. It also names further tools for tasks, appointments, search alerts, offices and ponds, which are shared lead pools.